Admin permissions in custom roles on Claude Enterprise plans let a role grant access to specific administrative areas, such as billing or privacy. Anthropic gives a two-part reason for including them: "fewer people need the keys to everything, and work doesn't have to wait on the few who hold them." The first part concerns how many people need full access, and the second concerns administrative work being held up by that small group.